A plant may take a marginal job for strategic reasons, or because of its relationship with the customer, and neither of those is known to a skill that reads a quote request. Accordingly, Claude is told to recommend bid or no-bid and explain its reasoning, but never to make the decision itself. That instruction is part of customer-inquiry-intake, one of the skills in the Claude for Manufacturing plugin from Anthropic.